**Q: I want to switch off Claude Code's telemetry, but I use Remote Control every day. Will any of the opt-outs break it?**

Two of them can. Claude Code sends two kinds of operational telemetry, usage metrics and error reports, and has three switches:

* `DISABLE_TELEMETRY=1` turns off usage metrics.
* `DISABLE_ERROR_REPORTING=1` turns off error reports.
* `CLAUDE_CODE_DISABLE_NONESSENTIAL_TRAFFIC` disables all non-essential traffic at once.

Setting `DISABLE_TELEMETRY` or `CLAUDE_CODE_DISABLE_NONESSENTIAL_TRAFFIC` also disables feature-flag evaluation, which can make Remote Control unavailable. `DISABLE_ERROR_REPORTING` doesn't have that effect, so it is the one to set if you want less telemetry without putting Remote Control at risk.